Reading the logs of a trial port, a team lead named Rashid finds that one helper agent ran on whatever model his session happened to be using, not the one his team agreed on. He wants to know whether that matters and how each role should be assigned.

Under the stress-test prompt of Anthropic's Claude Code Migration Kit, `prompts/03-stress-test.md`, it counts as a deviation and must be logged. The prompt tells Claude to set the model explicitly on every subagent call:

- Translators and the pilot implementer run on `[implementer model]`.
- Reviewers and the diff inspector, which compares the two trial translations, run on `[reviewer model]`.
- Fixers run on `[implementer model]` unless the Model plan says otherwise.

Both placeholders are filled from the Model plan signed off at the feasibility gate, so Rashid checks each call against that plan.